Average monthly active recipients in the EU is a figure that Anthropic tracks on an ongoing basis for its online services. It is calculated over a six-month period and reported under Article 24(2) of the DSA. Anthropic continues to monitor the number and has committed to publishing updated information at least every 6 months, so the finding for the period ending 31 October 2025 describes that period only.